# How the ACME Travel storefront turns a search into a booked trip

The travel example in Anthropic's anthropics/commerce-agents repository has two surfaces. Its merchant portal shows a supplier the weekly occupancy calendar, stages rate moves for a date window and applies them from a preview card. Its storefront, the subject here, does three things for a traveler: it quotes dated searches, lays out a trip day by day, and books the planned nights. A few files in the example's `api/` folder carry that work.

**Quoting.** `MockTravel`, in `api/mock_travel.py`, is the example's `StorefrontBackend`, the layer that serves the fixture data to the shopping side. It treats a `travel_date` filter as availability and enforces it. A result with a date comes back as a quote, which carries `free_cancellation_until` when the item is refundable, a `date_flex` rate strip, and `units_left_for_dates` when three or fewer rooms are left.

**Planning.** `api/itinerary.py` registers the `present_itinerary` tool. Each day of the plan is filled from products the session has already seen, and the arrangement of nights is recorded through `note_trip_plan`.

**Booking.** The first time a stay goes through `add_to_cart`, `MockTravel` books the nights that the itinerary planned, held as a `TripPlan`.

**Hosting.** `api/main.py` is the storefront host. It includes the itinerary extension and an `InMemoryMemoryStore`, which `MemorySeeder` refills from `data/memory-seed.json` at every boot. A companion file, `api/merchant.py`, serves the portal side: it supplies the `today` block on `/overview` and the `/occupancy` read.